**Q: In Claude Tag, we have credentials and domain entries set for the organization, for a workspace, and for one channel. Which gets checked first?**

The channel's. Agent Proxy, which attaches Claude Tag's credentials to outbound requests at the network boundary, works from the most specific level outward. It looks first at the credentials and domain entries of the Slack channel, then at those of the workspace, and finally at the organization's. Inside any one of those levels, it goes through the entries by priority. So for a request Claude makes from `#incidents`, whatever is set for that channel is examined before anything set for its workspace or for the organization as a whole.